An engineer maintains a Python security-audit script that teammates run from the terminal. The instruction is known before anything starts, so opening a conversation and then delivering the request as a second step feels like needless plumbing.

Claude Managed Agents lets the first message travel with session creation. The `initial_events` parameter of `client.beta.sessions.create` in the Python SDK takes a list of events, and a `user.message` event carries its text in a `content` list:

```python
session = client.beta.sessions.create(
    agent=AGENT_ID,
    environment_id=ENVIRONMENT_ID,
    initial_events=[
        {"type": "user.message", "content": [{"type": "text", "text": "Review the auth module."}]},
    ],
)
```

`AGENT_ID` identifies an agent that was created beforehand, and `ENVIRONMENT_ID` identifies the environment, the template used for provisioning the container. Both are required. Because the list is non-empty, the agent begins working in this call and the session comes back already `running`.